January 21, 2027 is the date Team and Enterprise admins need to act before if they want MCP servers' skills to stay disabled; doing so takes a change to two settings ahead of that day. Otherwise, according to the Claude changelog, eligible members on those plans get the feature on by default from then. Skills are instructions for doing a task well that an MCP server delivers with its tools, and the feature is Skills over MCP.